Compiler errors pointing at line 139 of `meeting_service_components/meeting_participants_ctrl_interface.h`, or at lines 57 and 65 of `rawdata/rawdata_renderer_interface.h`, can trace back to a missing standard header in the Zoom Windows SDK. The codes involved are C2061 ("syntax error: identifier 'uint32_t'"), C3646, C2059 and C2238. In the account given by the Zoom plugin for Claude, in its guide "Common Build Errors and Solutions", the SDK headers rely on `uint32_t` but never include the header that defines it, which is `<cstdint>`.